**The token looks right but fails**

A data analyst named Kofi copies an access token from his team's onboarding document into `ANTHROPIC_AUTH_TOKEN`. He compares it with the original by eye and sees no difference, yet Claude Code answers:

```text
Invalid auth token · Fix external auth token
```

Kofi has hit the invalid request header value error, and his copy-and-paste step is the likely culprit. The usual cause is a credential pasted from a document or chat that carried an invisible character or a stray line break along with it. HTTP headers can't carry those characters, so Claude Code stops the request before sending it.

Pasting from the same document again is not the recommended fix. Kofi reads the character position that the full message reports, re-sets the variable, and retypes the characters around that position by hand. Running `/status` then confirms which credential source is active.